**Questions a product manager asks about Claude buttons and Linked billing**

*Is this ready to build a launch around?*
Treat it with care. Claude Platform OAuth is a Beta Service: prerelease software provided under your agreement with Anthropic, such as the Commercial Terms of Service, and the Service Specific Terms. Endpoints, parameters and behavior are subject to change while the beta lasts, and the service might not be suitable for production use. Everything below carries that condition.

*How many kinds of Claude button exist?*
There are two, a sign-in button and a Linked billing button, and they share one design. The sign-in button sits next to your other sign-in options and uses a phrase such as "Sign in with Claude" or "Continue with Claude".

*If we offer Linked billing, what will our customers see?*
They see an approval page, spend caps and emails. Learn each of these before customers write in, since knowing what appears on their side is what helps your team support them.

*What control do our developers have over a Linked billing app?*
Test users can be added to the app, and the app can be published. Developers are also able to change the app or delete it.

*Can the design team restyle the button to match our brand?*
Only its size and the choice between the light and dark versions are open to change. The font, the colors and the logo's size relative to the words stay fixed. On a web page, resizing means editing only the `font-size` line of the button's CSS and leaving the size inside the `font` line alone.